Users of a Go-based terminal writing assistant stare at an empty screen until Claude's whole answer arrives. The maintainer wants to handle output piece by piece and still notice when something goes wrong partway.

Streaming fits this need: the response is delivered as a sequence of events. The Anthropic Go SDK starts one with `client.Messages.NewStreaming`, which takes a context and an `anthropic.MessageNewParams` struct and returns a stream.

```go
stream := client.Messages.NewStreaming(context.TODO(), anthropic.MessageNewParams{
	Model:     anthropic.ModelClaudeOpus5_6,
	MaxTokens: 1024,
	Messages: []anthropic.MessageParam{
		anthropic.NewUserMessage(anthropic.NewTextBlock("Outline a short story.")),
	},
})

for stream.Next() {
	event := stream.Current()
	fmt.Printf("%+v\n", event)
}

if stream.Err() != nil {
	panic(stream.Err())
}
```

`stream.Next()` drives the loop and `stream.Current()` hands over the event at that position. The opening call has no error return value; failures are read from `stream.Err()` once the loop has ended.